The client-side fallback middleware in the Claude SDKs (beta) responds to a refusal by sending the original request to the next model in the developer's list. It continues down the list until a model answers or no models remain. If all of them decline, no error is raised for that outcome. The caller instead receives the last refusal.